**Accept this change** and **Reject this change** are buttons under a change in the diff that the Claude Code VS Code extension opens when Claude proposes a text file edit. They let you keep only some of the changes, and they are available in diffs with up to 100 changes. With the **New Look** setting on, the buttons show on one change at first and move to the next as you decide. To rewrite a change, type in the diff. Keep the diff open and unsaved until you click **Yes** or **No** in the chat panel.